Each operation on a Claude Code cloud scheduled task calls for different inputs. A `trigger_id` must accompany `"get"`, `"update"`, `"run"` and `"list_runs"`. A `body` must accompany `"create"`, `"update"` and `"create_webhook_trigger"`, and `"run"` may include one or leave it out, so `"update"` alone needs both. `"list"` and `"get_run_log"` round out the eight values. Minimum versions are Claude Code v2.1.225 for `"create_webhook_trigger"` and v2.1.227 for `"list_runs"` and `"get_run_log"`. These values go in the `action` field of `RemoteTriggerInput`, the TypeScript Agent SDK type for the `RemoteTrigger` tool.